Step 4.5 of the `/written-consent` skill, part of the corporate-legal plugin in Anthropic's claude-for-legal GitHub repository, is a consequential-action gate that runs before output. It tells Claude to read `## Who's using this` in `~/.claude/plugins/config/claude-for-legal/corporate-legal/CLAUDE.md`. If the Role recorded there is Non-lawyer, Claude is to ask whether the user has reviewed the consent with an attorney. The skill drafts written consents, which are board or committee approvals given without a meeting, and its stated reason for the question is that executing one binds the entity and becomes a corporate record.